**Q: Zoom Video SDK for Web: how do I test whether a browser can handle it before initializing?**

Two methods on `ZoomVideo` do this. `ZoomVideo.checkSystemRequirements()` checks browser compatibility before init, and its result carries `audio`, `video` and `screen` values. `ZoomVideo.checkFeatureRequirements()` checks feature support and returns `supportFeatures` and `unSupportFeatures`; note the capital S in the second name. The `video-sdk/web` skill in the Zoom plugin for Claude shows both calls together:

```javascript
// Check browser compatibility before init
const compatibility = ZoomVideo.checkSystemRequirements();
console.log('Audio:', compatibility.audio);
console.log('Video:', compatibility.video);
console.log('Screen:', compatibility.screen);

// Check feature support
const features = ZoomVideo.checkFeatureRequirements();
console.log('Supported:', features.supportFeatures);
console.log('Unsupported:', features.unSupportFeatures);
```